# Design note: a provisioning job for Claude Tag Bundle Domains

**Goal.** Our job creates Bundle Domains through the beta Claude Tag organization endpoints of the Claude API. A Bundle Domain is a network rule that allows or blocks requests in the sessions that can use a Bundle. The first rule allows reads of the documentation paths on `example.com`.

**Headers.** The job keeps the version and beta values together in one setting, as Anthropic's example for Create Bundle Domain pairs them: `anthropic-version: 2026-10-21` with `anthropic-beta: experimental-claude-tag-2026-10-21`. The API key is read from the environment and sent as a bearer token, which in curl is `-H "Authorization: Bearer $ANTHROPIC_API_KEY"`.

**Body.**

```json
{
  "action": {"type": "allow"},
  "match": {
    "hosts": ["example.com"],
    "path_patterns": ["^/docs(/|$)"]
  }
}
```

We chose `^/docs(/|$)` because path patterns are RE2 regular expressions that can match anywhere in the path. The leading anchor ties this one to the start, and it accepts `/docs` and anything that begins with `/docs/`. Methods and ports stay at the defaults for an allow: `GET`, `HEAD`, and `OPTIONS` on port 443.

**Stored identifiers.** Each record keeps two values in separate columns. The rule's `id` carries the prefix `apr_` (for example `apr_01SvpyRQK3nN6eH9uhRA7n1q`), and the owning `bundle_id` carries `capp_` (for example `capp_011CZkZjLP1cWxj5EtMmdgbq`). A prefix check catches swapped columns.

**Retries.** The request can be repeated after a timeout or a 5xx, and it returns 409 if the Bundle Domain was stored. The code `domain_already_exists` in `error.details.error_code` means that another Bundle Domain of the Bundle has the same `match` and `action`.

**Known limit.** In an Anthropic-hosted environment, these rules do not govern Claude's fetch tool or API requests and Git operations on GitHub.